**Questions and answers on Enterprise Frontier Safeguards and customer arrangements**

*What is Enterprise Frontier Safeguards?*
It is a Claude Messages API feature that provides Zero Data Retention (ZDR) to eligible organizations that use Claude's most capable models.

*What is Sealed Safety Data, and where does it go?*
The term refers to encrypted copies of the organization's prompts and responses. These copies are written to storage that the organization itself owns.

*Who looks at flagged cases?*
Automated safety monitoring finds the cases, and the organization's own team reviews them. Anthropic Human Review is always off under Enterprise Frontier Safeguards.

*Can reviewers work from their own tools?*
Yes. Through the Safety Cases API, an organization's tools can list Safety Cases, read the flagged messages in them and send the team's response.

*Can a company extend the safeguards to its customers?*
An approved company can, through Enterprise Frontier Safeguards for customer traffic. The offer can be made to those of its customers who are eligible.

*Is there also a way for customers to pay for their own usage?*
That is a separate Messages API feature named linked billing. A developer's customers pay for the Claude usage in the developer's product through their own Claude organization.

*Are service tiers part of the safeguards?*
Service tiers are a different platform feature, concerned with capacity. They let a request use the Priority Tier capacity of the organization.